`setGlobalTracerProvider`, `setGlobalContextManager` and `setGlobalPropagator` are the three global registrations in OpenTelemetry setup for the Anthropic TypeScript SDK, and each has a separate job. The first, on `trace`, registers the tracer provider. The second, on `context`, lets SDK spans nest under the application's spans. The third, on `propagation`, supplies the propagator that the SDK uses for the `traceparent` and `baggage` headers.

```typescript
import { context, propagation, trace } from "@opentelemetry/api";

trace.setGlobalTracerProvider(provider);
context.setGlobalContextManager(new AsyncLocalStorageContextManager());
propagation.setGlobalPropagator(
  new CompositePropagator({
    propagators: [new W3CTraceContextPropagator(), new W3CBaggagePropagator()],
  }),
);
```